For a classic claude.ai project, chat activity in the requested period is what puts it in a Claude Enterprise Analytics API listing; for a project in the new projects experience, it is activity in that period. The kind of project also decides which call to make when collecting IDs for project tags (beta). With the Analytics API turned on and the `read:analytics` scope, classic projects come from Get Chat Project Usage, and the others come from `GET /v1/organizations/analytics/projects`.